**If I go through Google Cloud, am I still calling the real Claude API, or some Google-hosted copy of it?**

With Claude Models on Google Cloud (Anthropic managed), you are calling the Claude API itself, and Anthropic runs it. What changes is the route in: you reach it through your Google Cloud project. Google Cloud takes care of two jobs, access and billing. In practice, you subscribe in Google Cloud Marketplace, enable services on the project, and control who can do what with Google Cloud IAM (identity and access management) roles such as `roles/claude.user`. Google Cloud has two Claude offerings, so confirm that yours is the one labeled **Anthropic managed** before you follow setup instructions for it.